**What `task_budget` does when the job cannot fit**

`task_budget` gives Claude a token countdown for an agentic loop (Messages API beta, header `task-budgets-2026-03-13`). When the total is clearly insufficient, for example 20,000 tokens for a multihour agentic coding task, a supported model such as Claude Opus 5.6 might avoid starting work it cannot complete. Three outcomes are possible: it declines the task altogether, it cuts the scope down aggressively, or it ends early with a partial result. From the outside, this behavior can resemble a refusal.